Matter workspaces, the per-client context folders of the employment-legal plugin in Anthropic's claude-for-legal repository, are off by default. In-house users run at practice level only and never see them. The feature can be turned on in two ways: at cold-start, the plugin's first-run interview, for users in private practice, or by editing the `## Matter workspaces` section of the practice-level CLAUDE.md, the file that holds the practice profile.